A product manager looking at the stored data for claude.ai finds three entries that all begin with "intercom" and end in a string of characters. She is curious what they are for and how long they stay.

These are third-party cookies from Intercom, set on .anthropic.com and .claude.ai. Anthropic lists them as follows:

- `intercom-device-id-#######` serves functionality and security and lasts 9 months.
- `intercom-id-#######` serves support preferences and lasts 1 week.
- `intercom-session-#######` serves support preferences and lasts 1 week.

Although an outside company sets them, Anthropic classes all three as Necessary cookies. That category provides basic functionality of Anthropic's Services and cannot be refused, unlike Analytics and Marketing cookies, which are not necessary to deliver the Services. She can match her entries to these names by the part before the final hyphen.